# The life of one subtask in a Claude multiagent workflow

Follow a single prompt, "list the untested functions in the parser module", through Anthropic's Python example of an orchestration mode on the Claude API. The mode is a session-level switch under which the main model (`claude-opus-5-6`, the orchestrator) splits substantive tasks among parallel subagents through a custom `Workflow` tool. This multiplies token usage, so the mode suits work that justifies the cost.

**Admission.** One `Workflow` call can queue up to `MAX_TOTAL_SUBTASKS` prompts. At most `MAX_CONCURRENT` of them (10 in the example) are in flight together; the PHP port runs them one after another.

**Lookup.** Before any subagent starts, the prompt is hashed with SHA-256 and looked up in the journal, a local JSON file of recorded results. A hit returns the stored text. Because of this lookup, rerunning an interrupted fan-out of dozens of subagents recomputes only the unfinished subtasks.

**Investigation.** On a miss, `run_subagent` opens a small nested agent loop with two tools, bash and `report_findings`. It passes `output_config={"effort": EFFORT}`, so the subagent works at the main loop's effort level, `xhigh`.

**Report.** A call to `report_findings` ends the loop, and the tool input comes back as `json.dumps(block.input, indent=2)`. A subagent that uses up `MAX_SUBAGENT_TURNS` first returns "(subagent hit the turn limit before finishing)". One that breaks outright becomes an error string while the other subtasks carry on.

**Challenge.** When the first wave is complete, a second wave runs over the same subagent path. The verifier assigned to the parser result re-derives its claims from the underlying material, tries to refute them, and defaults to refuted when uncertain.

**Delivery.** The orchestrator receives the original result together with the verdict and weighs the two.